**Q: Won't combining a vector index and a BM25 index mean a lot of glue code? They work completely differently inside.**

They do differ inside, but from the outside they look almost the same. In the Python RAG (retrieval-augmented generation) pipeline from Claude Academy's Building with the Claude API course, the `VectorIndex` class (semantic search with embeddings) and the `BM25Index` class (lexical search with BM25) have nearly identical APIs. Each one offers an `add_document()` method and a `search()` method.

That consistency is what makes it straightforward to wrap both in a single class named `Retriever`. The `Retriever` works through those two shared methods, so the different search implementations can be combined without tight coupling between them.